**A gate in front of the tool executor**

An agent that executes every tool call it finds in a response is missing a check. Before dispatching anything, it should rule out two situations. In one, the response was refused, shown by a `stop_reason` of `refusal`. In the other, the response hit the rare `schema_enforcement_failed` case and has to be discarded. Tool calls from either kind are left unrun. Both rules are part of handling the last response in Resumable Messages, which are in beta on the Claude API and use the `resumption-2026-10-08` header.